# How to Prepare a Team or Enterprise Organization for the Claude Design Move

Standalone Claude Design (claude.ai/design) closes on December 14, 2026, and its projects and design systems move into Claude, where this work takes the form of artifacts. Owners on Team and Enterprise plans have five jobs.

1. **Confirm that artifacts are on.** On Team and Enterprise plans, a project can move only when artifacts are turned on for the organization. Enterprise plans with custom roles add a condition: the role of the person moving the project must include artifacts too.

2. **Confirm that design systems are on.** Enterprise plans have them off by default.

3. **Decide who moves what.** Design systems move the same way projects do. The owner of each design system can move it, or an owner of the organization can move everything at once. With the HIPAA-ready configuration, design systems move only when an Owner or Primary Owner uses "Move everything."

4. **Clear the blockers reserved for Owners.** A design system may fail to move because Design systems is off for the organization, or because its owner's role doesn't include design systems. An Owner has to fix reasons like these, and the design system is then moved again.

5. **Set a default design system.** Having one helps members get the most out of artifacts. Open the Artifacts page (called Library for some accounts), open the Claude Design menu, and choose "View design systems." In the menu of the design system you want, choose "Set as default."

Members find moved design systems in the design system menu when they make designs and slide decks in Claude.